Three teams at a media company call Claude through Google Vertex AI from TypeScript. One is content with ordinary Google Cloud sign-in, another has a service account key file, and the third must act as a different service account. Their architect, Ruth, wants to know whether one library covers all three.

The Anthropic SDK for Google Vertex (`@anthropic-ai/vertex-sdk`) does, because its `AnthropicVertex` client supports three authentication methods:

1. **Default authentication.** The client automatically uses the default Google Cloud authentication flow.
2. **Custom `GoogleAuth` configuration.** A `GoogleAuth` object from `google-auth-library`, for instance one with a `keyFile`, is passed in the `googleAuth` option.
3. **Pre-configured `AuthClient`.** A ready-made authentication client is passed in the `authClient` option, for advanced cases such as impersonation.

Ruth assigns the first method to the first team, `googleAuth` to the key-file team, and `authClient` to the third.